**Q: Cloud sandbox or self-hosted sandbox in Claude Managed Agents: what's the difference?**

They differ in whose infrastructure the sandbox runs on. With Claude Managed Agents (beta), the cloud option gives you secure, Anthropic-managed sandboxes that come with preinstalled packages and network access. A self-hosted sandbox runs on infrastructure you control, and it is intended for workloads with compliance or data-residency requirements.

You make the choice in the environment, which is the configuration for where sessions (running agent instances) execute. Pick the cloud sandbox when you want one provided for you, and the self-hosted sandbox when such requirements call for execution on your own infrastructure.